**Newbie question! I called `query()` once in the Claude Agent SDK, but I'm seeing several assistant messages, each with token counts. I thought one call meant one request to Claude. What's going on?**

One `query()` call can cover several round trips. Claude may respond, call tools, receive the tool results, and then respond again, all inside the single call you made.

Each of those request/response cycles is called a step. Every step produces at least one assistant message, sometimes more, and those messages carry token usage. A call in which Claude uses tools and then writes a final answer therefore reports usage for more than one step. Note that messages from a turn with multiple tool uses share an ID, so several messages can belong to the same step.